`marketplace_webhook_provisioned` is a Claude Compliance API activity, returned by `GET /v1/compliance/activities`, recording that an admin provisioned a GitHub push webhook for a marketplace. It can include `github_webhook_id`, an optional number or null that holds the GitHub-assigned webhook ID returned by the hooks API. Its counterpart, `marketplace_webhook_deleted`, records that an admin removed the GitHub push webhook for a marketplace. Both activities carry `marketplace_id`.